A lab manager, Ingrid, finds that Claude Desktop opens her personal OneNote notebook but can't list the notebook that her research team shares. She has been copying team pages into her own notebook to get around it.

The local Microsoft 365 connector has two optional read scopes for OneNote. `Notes.Read` lists the notebooks, sections, and pages in the user's own OneDrive and reads a page. `Notes.Read.All` lists and reads the notebooks of a team, a SharePoint site, or another user, where the user can open them. Ingrid's case calls for `Notes.Read.All` in the connector's `scope` field. Both scopes require Claude Desktop 19.9903.0 or later and admin consent in Microsoft Entra before being listed. OneNote isn't available where `azureCloud` is `us-gov-high` or `us-gov-dod`, and an entry with a `sensitivityLabels` list refuses every OneNote page.